GC AI offers a responsive, Claude-powered legal platform that its founders built using their domain expertise. As described in Anthropic's Founder's Playbook, the platform is designed for how in-house legal teams actually work. That means accounting for company-specific playbooks, cross-functional stakeholders and variable risk tolerance thresholds.